**Which systems does plan-payroll connect to?**

Its foundation is the business's ledger, meaning the accounting system that holds the books: MYOB, NetSuite, QuickBooks, Xero or Zoho Books. On top of that, the plan-payroll skill in Anthropic's Small Business plugin draws extra detail from email (Gmail or M365), from payment tools (PayPal, Square and Stripe), and from a payroll system, either Gusto or QuickBooks Payroll. For data that isn't coming through a connector, the skill falls back to CSV files and uploaded timesheets.